**Q: Which TypeScript SDK release brought in Opus 5.6 and Sonnet 5.6? Anything else message-related in it?**

That was version 1.24.0 of the Anthropic TypeScript SDK, released on 2026-12-21. It added the model identifiers `claude-opus-5-6` and `claude-sonnet-5-6`.

Three other additions in 1.24.0 touch messages. The release introduced a new stop reason, `schema_enforcement_failed`, and it added thinking titles as a beta feature. It also added the `cmek_not_approved` error code to message creation. If your code branches on stop reasons or on the error codes returned when creating a message, those two new values are the ones to add to your handling.